`model`, `system`, and `tools` are agent-level settings in Claude Managed Agents (beta), Anthropic's hosted surface for server-managed stateful agents. They live on the agent and never on the session. This placement goes with a mandatory flow, written Agent (once) → Session (every run). An agent is created a single time and afterwards referenced by its ID, while a session is what each run gets. The `claude-api` skill in Claude Code covers this flow during `/claude-api managed-agents-onboard`.